The section reference rule governs Mode 1, the summary of all contract changes, in the amendment-history skill of Anthropic's claude-for-legal commercial-legal plugin. Every finding must carry an inline section reference so that the reader can verify it against the underlying contract document without searching. The skill's example reads: "Termination for convenience (§12.3): Added. Customer may terminate on 90 days written notice with no fee after the initial term." When a provision spans multiple sections, or its section number changed across amendments, all references are cited.